Least privilege, in the Anthropic Terraform provider's docs, means preferring workload identity federation or a key scoped to one workspace. For users who work with an organization-level credential, the docs add three practices: pin every module's version, commit the `.terraform.lock.hcl` file, and review changes to both the module versions and that lock file.